The chat assistant in a travel-booking app handles far more conversations than expected, and its developer wants a model with lower rates than Claude Opus 4.7's $5 / $25 and knowledge reaching later into 2026.

Claude Sonnet 5.6 meets both wishes. It costs $2 per million input tokens and $10 per million output tokens, and its reliable knowledge cutoff is October 2026. The context window is 1M tokens, and max output on the synchronous Messages API is 128K tokens, the same as Claude Opus 4.7. Claude Sonnet 5.6 has adaptive thinking always on, meaning that the model decides how much to think. The effort parameter steers that choice and defaults to `medium` on the Claude API, so the developer's tests should start from that setting.